**An invalid `/etc/claude-desktop-ssh/settings.json`**

`/etc/claude-desktop-ssh/settings.json` sets the no-connection time limit on a Linux SSH host for Claude Desktop, and it has conditions for its value, its owner and mode, and its file system. If it fails any of them, remote servers on the host start no new Claude Code engines until root fixes the file. Until then, each remote server keeps applying the limit that it already read, or only the 30 days if it read none.